An operations engineer wants Claude to work with several services that her company uses. She assumes that only one approved organization may build the connecting pieces, and that she has to wait if her service is not covered.

Model Context Protocol (MCP) has no such restriction on authorship: anyone can create an MCP server implementation. An MCP server is an interface that exposes an outside service's data or functionality as tools, prompts and resources. Service providers often make their own official MCP implementations. AWS, for example, might release an official MCP server with tools for its various services, though that is an illustration of what a provider could do. The engineer can check whether the provider of each service offers an official MCP server, and where none exists, she or anyone else can write one.